The DeepL plugin for Claude has three tools for text and three for documents among the 14 on its Claude marketplace listing. The text tools are `translate-text`, `rephrase-text`, and `correct-text`. The document tools are `upload-document`, `get-document-status`, and `download-document`. The listing describes DeepL as translating text and entire documents across 100+ languages and as rephrasing or correcting writing from chat.